A video producer finishes edits on her workstation and asks a colleague to automate sending them to the company's Zoom video library. The colleague scans the calls for channels and playlists but finds none described as an upload.

Uploading has its own group in the Zoom Video Management API. The endpoint inventory in the Zoom plugin, a partner-built Claude plugin in Anthropic's knowledge-work-plugins repository, lists it under a tag, or grouping label, named files, written in lowercase. That tag holds exactly one operation:

```
POST /video_management/files
```

Its summary is "Upload file for video management" and its operation ID is `uploadVODtFile`, spelled with a lowercase t between VOD and File. The path goes under the base URL `https://api.zoom.us/v2`. Because Zoom defines scopes per operation, the plugin says to check the Zoom API Hub operation page for the exact scopes before implementing the call.